Tom, a freelance bookkeeper, helps two clients use the same business report. One client's report shows payroll and online orders, while the other's has no such headings at all, and Tom suspects a setup mistake.

Both reports can be correct. The business-pulse skill in Anthropic's Small Business plugin treats a group of sections as conditional on a connector, the link to an outside tool. These are Commerce (Shopify), Fulfillment (Square), Payroll (Gusto), Ads (TikTok Ads), Card spend (Ramp / Expensify), Signatures (DocuSign), internal signals from RingEx Chat, and Customer Support (Zoho Desk). Each is included only if its connector is available, and Claude omits it entirely if not. A client without Gusto connected gets no Payroll section, and a client without Shopify connected gets no Commerce section.